**A correct secret is not enough if the worker is old**

A launcher can forward the per-session secret properly and still see the worker in its Claude Managed Agents (beta) self-hosted sandbox quit. Older workers, given no environment key, stop with an error that mentions that key and execute no tool calls. Upgrade the worker and keep the key on the host. Secret-only operation starts at Go SDK 1.72.0, TypeScript SDK 0.125.0, and Python SDK 1.5.0. For the `ant` CLI it starts at 1.32.0, though sessions that use memory stores need `ant` CLI 1.33.0 or later.